Campaign notes for a tabletop game master's companion arrive from Claude as a stream, meaning the reply comes in pieces as it is generated. The Ruby developer sees two kinds of cutoff. Some streams end at the 90-second mark while text is still flowing, and others fail after a long silence.

The Anthropic Ruby SDK applies two separate limits to streams. `stream_idle_timeout` watches for silence: by default, a stream that has started fails once it goes 5 minutes without data. `timeout` caps total length: when it is set on the client or in `request_options`, any stream running longer than that value is ended, even one that is still receiving text.

```ruby
anthropic = Anthropic::Client.new(timeout: 90)
```

This line explains the 90-second cutoffs for streams from that client. Silent failures at five minutes point to the idle default on a client with no shorter `timeout`.